A wedding-planning platform finishes a data-import project and destroys the Terraform resources that granted access for it. Afterwards the analyst is gone from the workspace as expected, but the import bot's service account still shows up in the organization's default workspace.

This matches how the Anthropic Terraform provider treats the two membership resources. Running `terraform destroy` on `anthropic_workspace_member` removes the user from the workspace. Running it on `anthropic_workspace_service_account` removes the service account from the workspace, with one exception: in the default workspace, destroy only sets the account's role back to `workspace_user`.

The bot therefore stays in the default workspace under the `workspace_user` role, whereas in any other workspace it would have been removed. If the platform has no further use for the bot, destroying its `anthropic_service_account` resource archives the account and its service account keys permanently.